A campaign brief with gaps creates a risk: copy gets invented to cover them, and someone has to track it down afterward. It is easier to receive a plain list of the missing inputs. In Claude Cowork's on-brand content workflow, you get that list by ending the prompt to Claude with "note anywhere the brief was thin so I know what to fill."